# Code review: a Python script that lists a Claude Tag Bundle's hosts

The script under review uses the `requests` library to call List Bundle Domains, a beta Claude API organization endpoint that returns the hosts a Claude Tag Bundle allows or blocks. Here `url` is the endpoint's address and `headers` carries the API key.

```python
r = requests.get(url, headers=headers)
if r.status_code == 403:
    raise SystemExit("forbidden")
for d in r.json()["data"]:
    print(d["action"], d["hosts"])
```

**Only the first page is read.** The response's `next_page` cursor is ignored. It should be sent back unchanged as the `page` query parameter until it is null, which marks the last page.

**The field paths are wrong.** In the endpoint's example response, `action` is an object such as `{"type": "allow"}`, and `hosts` lives inside `match`, beside `condition`, `methods`, `path_patterns` and `ports`.

**Printing hosts alone loses detail.** The example entry allows `example.com`, but its match also lists `GET`, `HEAD` and `OPTIONS`, the pattern `^/docs(/|$)` and port 443, with a null `condition` (and `read_only` false on the entry).

**"forbidden" hides the cause.** Four codes share status 403: `api_key_scope_missing`, `claude_tag_writes_not_enabled`, `compliance_configuration_restricted` and `organization_level_scoped_api_key_required`. The body's `error.details.error_code` says which one occurred. General Claude API HTTP errors are possible too, so other statuses need handling.

```python
params = {}
while True:
    r = requests.get(url, headers=headers, params=params)
    if r.status_code == 403:
        details = r.json().get("error", {}).get("details") or {}
        raise SystemExit(details.get("error_code") or r.text)
    r.raise_for_status()
    body = r.json()
    for d in body["data"]:
        print(d["action"]["type"], d["match"])
    if body["next_page"] is None:
        break
    params["page"] = body["next_page"]
```